Datapack-builder is a skill in the investment-banking plugin of Anthropic's financial-services GitHub repository that builds data packs, meaning standardized Excel workbooks ready for investment committee review. For healthcare and services companies, it names six key metrics to capture: locations or facilities, providers or employees, patients or visits (which it calls volume metrics), revenue per visit, payor mix and same-store growth.